**Q: What values does `graph_cloud` take in the Claude Office add-in manifest, and when do I actually have to set it?**

In manifests built with the claude-for-msft-365-install plugin, `graph_cloud` is one enum value and never a URL. Each value selects a fixed pair of Microsoft Graph and Entra endpoints inside the add-in.

- `global` is for Commercial or GCC tenants; it is the default and may be omitted.
- `us-gov-high` is for GCC High; it is auto-detected, and setting it explicitly pins it in the reviewed manifest.
- `china` is for 21Vianet; it is also auto-detected and set only to pin it.
- `us-gov-dod` is for US Gov DoD and is always required.

DoD cannot rely on detection because it shares an authority host with GCC High, so auto-detect picks GCC High.